Hannah leads adoption reporting at a design agency, and she wants her Ruby dashboard to show the projects that staff have in the new projects experience. Until now she has collected project names by asking team leads in chat.

Anthropic Ruby SDK 2.17.0, released on 2026-12-03, added an analytics list of projects in the new projects experience. The list was added as a beta feature, so Hannah's developer should treat it as beta when wiring it into the dashboard, and the project needs version 2.17.0 or later of the SDK.

That release made one other addition, the `organization_url_fetch_disabled` error code. If the agency's Ruby code branches on API error codes, the developer can add a case for that exact string during the same upgrade.